**Shortening an old tool result while keeping later thinking**

To save space, an agent on Claude Fable 5.2 trims a long message from early in the conversation and resends everything else, including thinking blocks generated after that message. The Claude API responds with a 400 saying that a block is bound to a different conversation. Rewording the system prompt or removing a tool would have triggered the same failure, because each thinking block belongs to the conversation as it stood when the block was produced. The mechanism is the preserved-thinking (history-editing) check, which Claude Fable 5.2 enforces on every account.